**`bucket_name` already taken on Google Cloud**

`bucket_name` is the name of the Cloud Storage bucket that the Terraform setup file creates for Enterprise Frontier Safeguards customer-owned storage (beta). If that name turns out to be taken, delete the storage destination, which is the Claude Console's term for Anthropic's record of your bucket. Next, go through the steps to create and test the bucket from the start, using a new name and a new empty folder. The key and roles made by the first apply stay in your project.